"First, look at your saved notes." A developer has typed that sentence at the top of every task sent to a model-railway layout planner running on `claude-sonnet-5-6`, worried that last weekend's track decisions would otherwise be ignored.

The reminder is unnecessary. Once the memory tool is enabled, on `claude-sonnet-5-6` or any other Claude 4 or later model, Claude checks its memory directory automatically before it begins a task. During the work it saves what it learns in files under `/memories`, and in later conversations it reads those files to resume where the earlier work ended.

What the developer must supply is the tool entry, `{"type": "memory_20250818", "name": "memory"}`, and a handler. The opening check reaches the application as a request such as `view` on `/memories`, and because the tool is client-side, the application runs it and returns the outcome in a `tool_result` block.